A backend developer named Tomasz wants his Python service to hand customers a real spreadsheet file. His usual `client.messages.create` call has no place to attach Excel know-how.

Claude Skills fit this job, specifically Anthropic's `xlsx` skill. Skills support requires `client.beta.messages`, and the `container` parameter that names the skill exists only in the beta API. The code execution tool is mandatory with Skills. The Claude Cookbook tutorial "Introduction to Claude Skills" (October 14, 2025) builds the request this way in the Python SDK, where `MODEL` defaults to `claude-sonnet-4-6`:

```python
response = client.beta.messages.create(
    model=MODEL,
    max_tokens=4096,
    container={"skills": [{"type": "anthropic", "skill_id": "xlsx", "version": "latest"}]},
    tools=[{"type": "code_execution_20250825", "name": "code_execution"}],
    messages=[{"role": "user", "content": "Create an Excel file..."}],
    betas=["code-execution-2025-08-25", "files-api-2025-04-14", "skills-2025-10-02"],
)
```

Tomasz replaces the message content with a description of the workbook he wants.